Tool search, which lets Claude 4.5 and later models load tool definitions on demand, has stable status on every platform that lists it:

* Claude API
* Amazon Bedrock
* Claude Platform on AWS
* Claude Models on Google Cloud (Anthropic managed)
* Claude Models on Google Cloud (Google managed)
* Microsoft Foundry

One condition applies to Amazon Bedrock's bedrock-runtime, where the tool search tool works through the InvokeModel API and not through the Converse API.